Reviewing a year of activity from a crossword publisher's puzzle-formatting agent, a developer wants to count how many completed steps the server actually examined. Claude Managed Agents (beta) makes the distinction in each tool-use event's `evaluation` object. `{"type": "always_allow"}` says the call ran because its policy lets calls through without a check. `{"type": "auto", "evaluated_permission": {"type": "allow"}}` says the server evaluated the call under `auto` and allowed it; this form carries no `reason_code`. Events recorded before `evaluation` was introduced lack the field, so an old `"allow"` is read as `always_allow` and an old `"ask"` as `always_ask`. This Python helper works on the event JSON:

```python
def policy_of(event):
    if "evaluation" in event:
        return event["evaluation"]["type"]
    return {"allow": "always_allow", "ask": "always_ask"}.get(
        event["evaluated_permission"]
    )
```

A `"deny"` with no `evaluation` returns `None` here, because a call to a tool that is not enabled involves no policy.